**I maintain a project README full of links and I'm prepping a launch campaign too. I assumed the Linkly plugin for Claude only shortens URLs, so I'd still have to hunt for broken ones myself. Is that right?**

No, it goes beyond shortening. The Linkly plugin in the Claude marketplace includes a skill called link-hygiene, which audits, shortens, and tracks the links in a document, README, or campaign, so both of your cases are covered.

According to the plugin's listing, link-hygiene can bulk-shorten links with consistent UTM tags, the tracking labels added to a URL. It can also check click performance and find dead or underperforming links using Linkly analytics. You could have it look for dead links in the README, then shorten the campaign's links in bulk with matching tags and check later how they perform.